Phase 1, Discovery, opens the five-phase workflow of Anthropic's create-cowork-plugin skill, which guides a user through building a Claude Cowork plugin from scratch. Claude is to ask what the plugin should do and what problem it solves, who will use it and in what context, whether it integrates with external tools or services, and whether a similar plugin or workflow exists to reference. Questions that the initial request already answers are skipped. Claude then summarizes its understanding and confirms it before moving on, and the output is a clear statement of plugin purpose and scope.